A chain of coworking spaces opens new offices often, and its network engineer wants the list of allowed network addresses for the company's Claude organization handled by a script. A colleague tells him not to bother, guessing that this is reserved for Claude Enterprise customers, while their member-support bot runs on a Claude Console organization.

The colleague is wrong. The Admin API has IP allowlist endpoints, and Claude Console organizations can call them just as Claude Enterprise organizations can. This sets them apart from endpoints such as groups or the Spend Limits API, which are Enterprise-only.

The IP allowlist endpoints are in beta for both organization types, which the engineer should record in his plan. The availability applies to direct use: these endpoints are not among those listed for Claude Platform on AWS or Claude Models on Google Cloud (Anthropic managed).